A newcomer fresh from a coding bootcamp types one short sentence into his terminal assistant and wonders whether that sentence is all that gets sent. It is not. Lydia Hallie's July 7, 2026 article on claude.com describes what Claude Code does when a user presses enter. It assembles the message together with five other things: the system prompt, the tool definitions, the user's `CLAUDE.md`, the conversation history, and any files in context. All of this is sent as one request to the API. So his single line travels in the same package as his earlier exchanges and whichever files are in context. On the server, that combined text is then tokenized, split into pieces mapped to integers, before it reaches the model.